The `_request_id` attribute, with its leading underscore, holds the request ID on a top-level response object in the Anthropic Python SDK. It applies when a Claude API call succeeds:

```python
client = anthropic.Anthropic()

message = client.messages.create(
    model="claude-sonnet-5",
    max_tokens=1024,
    messages=[{"role": "user", "content": "Hello, Claude"}],
)
print(f"Request ID: {message._request_id}")
```

If the API returns an error response, the SDK error exposes the ID as `request_id`, with no underscore in front. Any other response header is read with `with_raw_response`.